**Send, send, keep: handling a paused response**

Of everything a paused Claude API turn returns, two things travel into the next request and one stays behind. The finished blocks are resent, and they come from `content`. The token is resent too, and it sits in `stop_details.resumption`, shaped like this:

```json
{ "type": "available", "token": "Er0BCkYIBxgC..." }
```

The unfinished output is only there to inform you; the API replays that block itself on resume, so it never goes into `messages`. Resumable Messages (beta) reports that output in `incomplete_content`.